**Why guessing a newer beta date breaks refusal fallbacks**

Bumping the date at the end of a beta string, in the hope of getting a later version, does not work for server-side refusal fallbacks on the Claude API. The request fails with HTTP 400 unless the date is one of two: `2026-06-01` or `2026-07-01`. Written out in full, the valid strings are `server-side-fallback-2026-06-01` and `server-side-fallback-2026-07-01`. They enable the beta `fallbacks` parameter, which re-runs a declined request on a different model; the later date supports both the array form and the scalar `"default"` form.